# Review Notes: A Proposed Claude Tag Connector Setup

A new admin submitted this plan for connectors, the credentials that let Claude act in company tools from Slack through Claude Tag:

```text
Google Drive: GCP service-account key, domain-wide delegation, unrestricted
Confluence:   my personal login
BigQuery:     existing shared bot key, read and write
```

**Google Drive: change required.** Domain-wide delegation left unrestricted can impersonate any user in the domain. The recommended Google Workspace pattern is a virtual user like `claude@yourcompany.example.com` with the needed folders and calendars shared to it. If the service-account key stays, limit the delegation to that single subject and the minimum OAuth scopes.

**Confluence: change required.** The connected credential is Claude's account in the tool, and everyone in a channel where the connector applies can use it through Claude. A personal login would put your own access within their reach. Connect a dedicated identity that you control instead.

**BigQuery: two changes required.** Replace the shared bot key with an identity created specifically for the agent. Then drop write access. Read is the recommended level for data warehouses, as it is for knowledge and docs, monitoring, and go-to-market tools; read and write is recommended for code and issue tracking.

**On credential handling.** The credential is used by an org-managed agent and is injected at a network proxy outside the agent's sandbox. Scope still has to be set on the account, because the key's permissions are the ceiling on what Claude can do in the tool.